`mcp_server_name` ties an MCPToolset to the server it configures in the current format of Claude's MCP connector, a beta Messages API feature for remote Model Context Protocol (MCP) servers. An MCPToolset is an object in `tools` with `"type": "mcp_toolset"` that holds tool configuration. Its `mcp_server_name` matches the `name` of an `mcp_servers` entry. That entry keeps connection details such as `type`, `url`, `name` and `authorization_token`, and has no `tool_configuration`.

```json
{
  "mcp_servers": [
    {
      "type": "url",
      "url": "https://mcp.example.com/sse",
      "name": "example-mcp",
      "authorization_token": "YOUR_TOKEN"
    }
  ],
  "tools": [
    {"type": "mcp_toolset", "mcp_server_name": "example-mcp"}
  ]
}
```